**Q: What settings can go in the block at the top of a Claude Code `SKILL.md` file?**

That block is the YAML frontmatter, set between two `---` lines. The claude-automation-recommender skills reference lists these fields:

```yaml
---
name: skill-name
description: What this skill does and when to use it
disable-model-invocation: true  # Only user can invoke (for side effects)
user-invocable: false           # Only Claude can invoke (for background knowledge)
allowed-tools: Read, Grep, Glob # Restrict tool access
context: fork                   # Run in isolated subagent
agent: Explore                  # Which agent type when forked
---
```

The `name` and `description` fields identify the skill, with the description stating what it does and when to use it. Who may invoke it is controlled by `disable-model-invocation` and `user-invocable`. Tool access is restricted with `allowed-tools`, while `context` and `agent` deal with running the skill in a subagent.